**Reading one Claude API call line by line (TypeScript)**

A short program is enough to show how a TypeScript application talks to Claude. This one asks a geography question and prints the reply.

```typescript
import Anthropic from "@anthropic-ai/sdk";

const client = new Anthropic();

const response = await client.messages.create({
  model: "claude-opus-5-6",
  max_tokens: 16000,
  messages: [{ role: "user", content: "What is the capital of France?" }],
});

for (const block of response.content) {
  if (block.type === "text") {
    console.log(block.text);
  }
}
```

The first line depends on the npm package `@anthropic-ai/sdk`, which `npm install @anthropic-ai/sdk` adds to the project. Its default export is imported under the name `Anthropic`.

No credential appears in the file. Called without arguments, the constructor looks in the environment for `ANTHROPIC_API_KEY`, for `ANTHROPIC_AUTH_TOKEN`, or for a profile created by `ant auth login`. For local development this is the preferred form, and a key should not be hardcoded.

The call to `client.messages.create` carries three fields: `model`, `max_tokens` and `messages`. Each entry in `messages` has a `role` and a `content`, and here the only entry is a user turn.

The loop at the end exists because the reply is not a string. `response.content` has the type `ContentBlock[]`, and `ContentBlock` is a discriminated union, meaning a set of object types told apart by one shared field, in this case `.type`. Until that field has been checked, the compiler does not know that a block has a `.text` property, so writing `response.content[0].text` directly is a TypeScript error. The comparison `block.type === "text"` narrows the block and makes `block.text` legal inside the `if`.